One catch-all error handler in a recipe-scaling app retries every failed Claude API request, including those caused by the company's own encryption key. Some failures clear up, and others repeat forever. In a Claude Platform workspace with a customer-managed encryption key (CMEK), three key errors can appear after setup, and only one of them is meant to be retried.

| Error | Status | Meaning | Response |
| --- | --- | --- | --- |
| `cmek_key_disabled` | 400 | The key management service refused Anthropic's call | Fix the cause |
| `cmek_key_network_blocked` | 400 | Network access controls blocked the request | Fix the network rules |
| `cmek_key_unreachable` | 503 | Anthropic couldn't reach the key | Retry |

The developer splits the handler: the 503 goes to the retry path, while either 400 stops the retries and alerts whoever manages the key.